Seven of the 16 models supported for customers' traffic under Enterprise Frontier Safeguards (EFS) on the Claude API and Claude Models on Google Cloud (Anthropic managed) belong to one family, making it the largest group in this Messages API beta. EFS lets a company's eligible customers use Claude with safety data in a company-held or customer-held bucket. The family is Opus, and the versions are Claude Opus 4.5, 4.6, 4.7, 4.8, 5, 5.5 and 5.6.